**Q: I've done our books for years and pay most vendors through bills in Zoho Books. The connector picks those up for 1099 totals, yes?**

No. The connector has no bill object and no vendor-payment list, so only expenses count toward each payee's total, and a vendor paid through bills is invisible. The tax-season-organizer skill in Anthropic's Small Business plugin has Claude say so and, when the business uses bills, ask for the Payments Made or Vendor Balances export from Reports.

The year-end path starts with `list_contacts` and `contact_type=vendor`. It reads `track_1099`, Zoho's own 1099-eligible flag, and treats `tax_id_type` or the presence of a tax ID as the signal that a W-9 is on file. It then runs `list_expenses` per `vendor_id` for the tax year, summed on `total` by payment year.